Microsoft Foundry (hosted on Anthropic), Claude Models on Google Cloud (Anthropic managed) and Claude Models on Google Cloud (Google managed) match the Claude API model for model in their support for the browser and computer use SDK toolsets. These beta Python and TypeScript classes, which let Claude work in a browser or on a desktop, accept 14 models on all four through the Messages API:

- Claude Haiku 5.5
- Claude Sonnet 5, 5.5 and 5.6
- Claude Opus 4.8, 5, 5.5 and 5.6
- Claude Mythos 5, 5.1 and 5.2
- Claude Fable 5, 5.1 and 5.2